**Leaving a Claude Tag repository's access as it is**

Sometimes a Bundle update would change a repository's access by accident, such as a new write entry that covers something read-only. The beta Claude Tag API, available only to Claude Enterprise organizations, refuses a one-list request like that with status `400` and either `repository_read_only` or `repository_writable`. If the current level is the one you want, take the conflicting entries out of your list. The response identifies each of them in `error.details.repositories`.